**Who can move someone between Zoom breakout rooms**

Only the host of a Zoom meeting may move a participant from one breakout room to another. A co-host lacks that ability but shares the host's other management powers: creating, opening and closing rooms, assigning participants, and broadcasting messages. Ordinary participants hold none of these rights, moving included. This division of roles is set out in the breakout rooms reference of the partner-built Zoom plugin for Claude.